**Anthropic TypeScript SDK 0.116.0**

Version 0.116.0 of the Anthropic TypeScript SDK shipped on 2026-08-07 with API support for four features: session budgets, the advisor tool, pinned inference location, and skills auto-loading from GitHub. In the tools area, it made the bash tool's timeout and abort errors matchable by class. When setting a Managed Agents budget, note that the amount is in cents, so "500" means $5.